A graduate student in economics, Inès does her calculations in Jupyter. A friend suggests an analysis plugin, and she asks whether she would have to move her work to a different application to use it.

The Data Analyst plugin, published in Anthropic's knowledge-work-plugins repository on GitHub, has a connector category called notebook, written in the plugin's files as the placeholder `~~notebook`. The one server included for that category is Hex. Jupyter, Deepnote and Observable are listed as other options. Because the plugin's workflows are described by category rather than by product, any MCP server in the notebook category works, an MCP server being what connects the tool. Inès can stay with Jupyter by connecting an MCP server for it, while a Hex user has the included server.